"Did the slow checkout line up with yesterday's deploy?" is a typical question for an online furniture store's on-call assistant. The latency graph lives behind one hosted tool server, which returns a picture, and deploy history lives behind another. Today the developer makes separate Claude calls and stitches the answers together.

One call can cover both. The MCP connector, a beta feature that links the Messages API to remote Model Context Protocol (MCP) servers, can connect a single request to multiple servers. It can also get images from MCP tools, with charts and screenshots as typical cases.

Each server gets an entry in `mcp_servers` under a unique `name`, plus one toolset that references it in the request's `tools` array:

```json
[
  {"type": "mcp_toolset", "mcp_server_name": "metrics"},
  {"type": "mcp_toolset", "mcp_server_name": "deploys"}
]
```